"Not specified" is the label that Anthropic's legal summarization prompt tells Claude Opus 5.6 to use when a requested detail is not explicitly stated in the sublease agreement. It appears in this line of the user prompt:

```text
If any information is not explicitly stated in the document, note it as "Not specified". Do not preamble.
```

The first sentence is there to keep the model from filling a gap in the document. The second, "Do not preamble," asks it to skip introductory text and begin with the summary itself.